Two tickets landed on Nadia's desk at an agricultural-tech company: switch on the storage entry that a colleague set up in the Anthropic organization last week, and get rid of a test entry made by mistake. She has both IDs and a TypeScript maintenance script.

Both entries are external storage records, a beta resource in the Anthropic TypeScript SDK. For the first ticket, `client.beta.organization.externalStorage.activate` calls POST /v1/organizations/external_storage/{external_storage_id}/activate and returns a `BetaExternalStorage`. For the second, `client.beta.organization.externalStorage.delete` calls DELETE /v1/organizations/external_storage/{external_storage_id}, and its return type is different: a `BetaDeletedExternalStorage`. Each method takes the external storage ID followed by a params object.

```ts
const storage = client.beta.organization.externalStorage;
const active = await storage.activate(newStorageID, { ...params });
const gone = await storage.delete(testStorageID, { ...params });
```

The two ID variables hold Nadia's IDs, `params` holds each request's parameters, and `client` is the SDK client.